# Exercise: complete the webhook check (Claude Managed Agents, Java)

A Java web service receives webhooks from Claude Managed Agents and must verify them with the Anthropic Java SDK's beta API. The handler has three values in scope:

- `rawBody`, the request body as it was received
- `rewrittenBody`, produced by parsing the JSON into an object and serializing it again
- `requestHeaders`, a `Map<String, List<String>>` of the request's headers

The client comes from `AnthropicOkHttpClient.fromEnv()`. Work out the following before reading on.

1. Which of the two bodies goes to `.body(...)`?
2. How does the header map reach `.headers(...)`?
3. Where does the signing secret come from?
4. What does the call check, and how does it report failure?

## Solution

```java
import com.anthropic.core.UnwrapWebhookParams;
import com.anthropic.core.http.Headers;

var webhookEvent = client.beta().webhooks().unwrap(UnwrapWebhookParams.builder()
    .body(rawBody)
    .headers(Headers.builder().putAll(requestHeaders).build())
    .build());
```

1. `rawBody` is the correct choice. Verification needs the body as received, so `rewrittenBody` is ruled out even though it describes the same event.
2. The map is loaded into a `com.anthropic.core.http.Headers` builder through `putAll`, and the built object is what `.headers(...)` on the `com.anthropic.core.UnwrapWebhookParams` builder is given.
3. No secret appears in the code. A client built with `fromEnv()` reads it from the environment variable `ANTHROPIC_WEBHOOK_SIGNING_KEY`, so that variable has to be set where the service runs.
4. `unwrap` makes two checks, one on the signature and one on the timestamp, and also parses the event. Success yields the parsed event, stored here in `webhookEvent`. Otherwise the method throws `AnthropicWebhookException`, and the handler has no verified event to act on.